**We version everything by date. Surely `2025.06.18` and `2025.6.18` are the same thing to the MCP Registry?**

They look alike, but the MCP Registry (in preview) classifies them differently, and both carry a caution flag. `2025.6.18` is a semantic date, meaning a date that is also a valid semantic version, and it is recommended, as is `2025.11.25`. `2025.06.18` is a non-semantic date and is merely allowed, like the hyphenated `2025-06-18`. The difference has an effect: the registry parses semantic versions for sorting, while a version that fails to parse is always marked "latest". For a date-style `version` in `server.json`, prefer the semantic form.